Influencing buyer journeys and AI citations is the goal AirOps gives for taking part in forums, Reddit, and review sites. The company calls this activity "Engage key communities" and lists it last among four things users can do with its Claude-powered product in the Claude Marketplace, the AirOps AI Marketing Platform.